# Workspace pairings in Claude Tag

Claude Tag lets people mention `@Claude` in Slack, and it runs in a workspace through a **workspace pairing**. A pairing is the link between one Slack workspace, or one Slack Enterprise Grid, and a Claude organization. An organization's first pairing is made during Claude Tag setup, and any others are added afterward.

## How many pairings are allowed

The relationship is one-to-many in a single direction. A Claude organization may connect several Slack workspaces. Each Slack workspace or Enterprise Grid, however, can be paired with just one Claude organization at a time.

This matters for companies that run more than one Claude organization, such as a parent company whose subsidiary has its own. Both organizations cannot hold the same workspace at once, so they should settle which of them will hold the pairing before anyone connects.

## Who can add a pairing

Adding a workspace after setup calls for a role on each side of the link:

| Side | Required role |
|---|---|
| Claude organization | Owner |
| Slack workspace being added | Workspace Admin or Grid Org Admin |

The person adding the workspace needs both roles. Being a Slack Workspace Admin without being an Owner in the Claude organization is not enough, and neither is the reverse.

## Organizations that used Claude in Slack

Some organizations used the earlier Claude in Slack app. For them, a newly paired workspace joins the existing one, and the existing workspace is not replaced.